Every artifact in an MCP tunnel release for Claude Enterprise gets two checks by digest, one on its signature and one on its provenance. Both expect the issuer `https://token.actions.githubusercontent.com`, passed with `--certificate-oidc-issuer`. Both also expect this identity pattern, passed with `--certificate-identity-regexp`:

```
^https://github\.com/anthropics/(mcp-gateway|tunnel)/\.github/workflows/publish\.yml@refs/heads/main$
```

The MCP tunnel releases page supplies a new pattern if the signing identity ever changes. With cosign 3 or later, the signature command is `cosign verify`, and the provenance command is `cosign verify-attestation --type slsaprovenance1`.